**How the hill-climbing HTML report is built**

Hill-climbing, in the claude-api skill's `/claude-api hillclimb` workflow, means improving a Claude-powered app against a fixed eval: run the eval, read the failures, change something, and run again. Each pass is a round, and everything a round records lives in a flow directory, `.claude/hillclimb/<flow>/`. Two views of the results are refreshed every round. One is the status table, a row per round. The other is an HTML report, produced by pointing a report builder at the flow directory, which lets a person drill into the results visually.

The skill has two builders. `shared/evals/report/build-report.mjs` is the full viewer and is the one to use whenever it is present on disk. When it is absent, `shared/evals/report/build-report-lite.mjs`, the lite builder, takes its place. Both paths resolve against the skill's base directory, and either script runs under `node` or `bun`.

Their outputs differ in depth. The full viewer writes one self-contained `report.html` into the flow directory, holding an exec-summary table, trend charts, a side-by-side comparison of transcripts, and the diff for each round. The lite builder produces a summary table and per-case rows that give the primary metric for each round, with a link to every trace file. Whichever builder runs, `trajectory/scores.tsv` is written as well.

Neither builder asks for special input. The report is assembled from files that the round has already left behind: `summary.json`, `results.jsonl`, the `traces/` directory and the `change.*` files. Building the report therefore adds one command to a round and no new artifacts to prepare.